**Installing from a git address in a Claude Code session**

Two conditions matter when you hand a git address, for example the GitHub shorthand `owner/repo`, straight to `/plugin install` in Claude Code. The command should be typed at a moment when Claude is idle, and an `https://` address should contain no username. Your version matters as well: before v2.1.337, typing the command still produced the failure. The message that points to this problem is `Marketplace "<name>" not found`, where a marketplace means a catalog of installable plugins.